Anthropic's status line test for Claude prompt caching varied the position of one small piece of changing text. The line was 25 tokens long. Placed at the front of the system prompt, it made each request write the whole conversation to the cache. Moved to the end of the newest user turn, it left the cache read intact. Size was not what mattered: the cache matches the request prefix byte for byte, so a change early in the request invalidates all the content behind it.